`create_stream(params)` in the Claude API Rust SDK returns a stream that the SDK does not retry once it has started. If the stream breaks partway through Claude's response, the SDK makes no new attempt on the program's behalf. An API error in the middle of a stream is reported as `anthropic::StreamError::Event`, which has a `kind()` method, and any second attempt is left to the application's own code.